**Pull request: make the intake-form Agent Skill's scripts easier to find and harder to crash**

*(An illustrative change description for a Python-based Agent Skill, a folder of instructions and scripts that Claude uses on Claude Platform.)*

**Why.** Test sessions showed two kinds of skipped material. A link to the extraction steps went unfollowed, a missed connection that suggests the link might need to be more explicit or prominent. `reference/notes.md` was never opened. Ignored content like this might be poorly signaled in the main instructions or unnecessary, and on review it proved unnecessary, so it is deleted.

**Change 1: explicit command sequence.** The instructions now copy `pdf/forms.md` from Anthropic's PDF form example. Both commands run from that file's directory:

```bash
python scripts/check_fillable_fields <file.pdf>
python ./extract_fields.py <input.pdf> <fields.json>
```

The first reports whether fillable form fields exist and so chooses between "Fillable fields" and "Non-fillable fields". The second applies only to fillable PDFs and points to `pdf/extract_fields.py`.

**Change 2: argument check.** In the example script, `write_field_info(pdf_path: str, output_path: str)` reads the PDF with pypdf's `PdfReader`, gets the fields and saves them using `json.dump`. We adopt its guard:

```python
if len(sys.argv) != 3:
    print(f"Usage: python {sys.argv[0]} <pdf_path> <output_json_path>")
    sys.exit(1)
```

**Change 3: solve, don't defer.** Our `process_file(path)` helper was `return open(path).read()`, which failed and left Claude to sort it out. The read now sits in a `try` block with these handlers:

```python
except FileNotFoundError:
    print(f"File {path} not found, creating default")
    with open(path, "w") as f:
        f.write("")
    return ""
except PermissionError:
    print(f"Cannot access {path}, using default")
    return ""
```

An absent file gets created with empty content, an inaccessible one falls back to a default, and both cases print an explanation.